**Q: How do I start the math-proof solo skill in Claude Code, and can I choose where its files go?**

Type the command followed by the problem, either stated in full or as the path of a file that holds it:

```
/math-proof:solo <problem statement, or the path of a file holding it>
```

To pick the folder where the run keeps its files, put a `DIR=` token at the very start, before the problem. The skill's argument hint shows the shape:

```
[DIR=run-directory] <problem statement | problem-file>
```

Quote the path if it contains spaces. Without a `DIR=` token, the run directory defaults to `./math-proof-solo` under the current directory. The skill comes from the math-proof plugin in Anthropic's claude-plugins-official repository.